# Questions and answers: inspecting and editing Claude Code hooks

**How do I see which hooks are configured?**
Type `/hooks` in a terminal session. A browser opens with your configured hooks. Pick one to read the complete text of what it runs and learn where it's defined, such as its settings file's path or its plugin's name.

**Why are some events missing from the list?**
To browse every hook event, including those with no hooks configured, choose `All events` at the end of the list.

**Can I delete a hook from that menu?**
No, the `/hooks` browser is read-only. For a hook defined in a settings file, open that file and remove the hook's entry.

**Do I have to reload after editing the file?**
Normally not. A file watcher detects direct edits to hooks in settings files and applies them automatically.

**I set `"disableAllHooks": true` in my user settings. Why do hooks still run in one repository?**
Claude Code uses whichever value is left once settings precedence applies. Look in the project's `.claude/settings.json`, because `"disableAllHooks": false` there overrides your user-level `true`. Hooks from managed policy settings are another explanation, since user settings can't disable them.

**What does a hook receive, and how does it answer?**
That depends on the hook type. A command hook, which is a shell command, reads JSON from stdin and reports back using its exit code, stdout, and stderr. An HTTP hook, which is an endpoint, gets identical JSON in the body of a POST request and reports back in the HTTP response body.